**Q: When an MCP tool handler returns structured data, do I drop the text content and send only the object?**

No, the pattern in the Node/TypeScript guide of Anthropic's mcp-builder skill returns both. For v1 of the MCP TypeScript SDK, the handler passed to `server.registerTool` builds one output object and hands it back two ways:

```typescript
async ({ param }) => {
  const output = { result: `Processed: ${param}` };
  return {
    content: [{ type: "text", text: JSON.stringify(output) }],
    structuredContent: output // Modern pattern for structured data
  };
}
```

`content` holds a text item with the output serialized by `JSON.stringify`, while `structuredContent` holds the object itself. The guide's comment calls `structuredContent` the "Modern pattern for structured data". In that example, the object's shape matches the tool's `outputSchema` of `{ result: z.string() }`. The guide is meant only for projects already on v1.